**Two extra powers that the project tag scopes grant**

Project tag scopes on a Claude Admin API key (project tags are in beta, header `ce-project-tags-2026-10-09`) lift two restrictions that apply to people in claude.ai. First, the key reads and sets tags on projects throughout its organization, private ones included, with the exception of projects that return a `404` error; in claude.ai, setting tags is reserved for people who can edit the project. Second, the key can remove the value of a tag key that the organization requires on newly created projects, which a person in claude.ai can change but never remove.